**Q: I keep wondering why anyone would spend time on brainstorms, prototypes and interviews with Claude instead of just building. What's the case for it?**

A: The case that Anthropic's Thariq Shihipar makes is about cost. Near the end of "A field guide to Claude Fable 5: Finding your unknowns", dated July 6, 2026, he writes: "Every explainer, brainstorm, interview, prototype, and reference is a cheap way to find out what you didn't know before it gets expensive to fix." His recommendation follows from that: start your next project by asking Claude to help you find your unknowns, meaning the gaps between what you have told Claude and what the work actually requires.